**The `strict` field of a marketplace entry**

`strict` is a field of a Claude Code plugin marketplace entry, the record that lists a plugin in a marketplace. It determines whether the entry may add components to a plugin that already has its own `plugin.json` manifest, and its default value is `true`. `strict` is one of the entry's own fields. Beyond those, an entry accepts every field of the plugin manifest, with the directory listing fields as the only exception.